**Note to an engineer joining a team that evaluates its Claude app**

You have been asked to build an eval for our document search flow, ahead of a prompt rewrite. An eval is a set of input examples, a runner that puts each one through the app, and a grading method. Here is what to keep in mind before you open an editor.

Our Claude application has six flows, and you will be tempted to cover them all at once. Please don't. One eval measures one flow, so six flows would mean six separate evals. The single suite that spans everything, the "grand unified eval", is a recognized way for this work to go wrong. Build the search eval and stop there.

You do not need to bring in an eval framework, rearrange the repository, or convert inputs to a special schema. Read how the code is organized today and fit the eval into it. A plain Python script, a CLI or a pytest suite are all acceptable shapes for the runner.

Should you decide to draw inputs from production traffic, the questions about retention and personally identifiable information (PII) are mandatory. Ask them before you pull any data. Raising them after the input file is committed is too late.

Finally, show the search owner both the inputs and the grading method, and wait for approval of each. Those two sign-offs are what you are really delivering. You could generate forty believable queries and a reasonable-looking rubric by yourself, but if the owner never saw them, nobody would trust the scores.